Your key's reach across organizations affects which sessions the Claude Compliance API can find. Take a valid ID for a session on a user's machine (a local session) that belongs to a different parent organization: the request fails with `Local session not found.` A cloud session (a remote session) in an organization outside what the key can read fails with `Remote session not found.` In both cases the status is 404 and the error type is `not_found_error`.